**My agent launched a background process in its sandbox. I paused the agent on our self-hosted Claude Managed Agents server. When does that process die?**

It keeps going until the session's container or pod ends. Interrupting the session isn't what terminates a background process, so its lifetime is tied to that container or pod.

The situation is looser if your worker runs outside a container or pod. In that setup, background processes can stay alive even after the worker itself has ended.

The fix is to stop the sandbox yourself. Seeing `paused` reflects only what the server has recorded about the agent's own sessions, so check which containers or pods are still running.